`k12-lesson-plan-creation`, an agent skill in the anthropics/k12-teacher-skills repository, keeps displayed items in the teacher's document. Anything the teacher displays, whether a video, a photo or a projected image, lives in the lesson plan, where it is named in Materials and in the script of the phase that uses it. A student page carries only what is printed on it. Offers and pointers to the chat conversation stay out of the documents entirely.